**Q: After the SDK falls back from one Claude model to another, how do I tell which one actually replied?**

Look at the response itself. With client-side fallback (beta SDK middleware that retries refused Messages API requests on models you list), the response names the model that answered. In Python that's `response.model`:

```python
from anthropic import Anthropic, BetaRefusalFallbackMiddleware

client = Anthropic(
    middleware=[BetaRefusalFallbackMiddleware([{"model": "claude-opus-4-8"}])],
)
response = client.beta.messages.create(
    model="claude-opus-5-5",
    max_tokens=1024,
    messages=[{"role": "user", "content": "How do I prevent buffer overflows in C?"}],
)
print("Served by", response.model)
```

You also get `fallback` blocks, which mark the handovers from one model to the next. Server-side fallback reports both things as well: the answering model's name and the `fallback` blocks.